Samir supports a research lab's compute setup. A scientist sends him two IDs, one for a workspace and one for a unit of queued work inside it, and asks what he can find out about that one job.

The beta Environments API of the Claude platform calls such a unit a work item, and its Get Work Item endpoint retrieves detailed information about a specific one:

```
GET /v1/environments/{environment_id}/work/{work_id}
```

Work item paths are nested under the environment, so the request needs both identifiers. Samir puts the environment's ID in place of `{environment_id}` and the work item's ID in place of `{work_id}`, sends the `GET` request, and reads the detailed information that comes back for that single item.